**I've worked with plenty of APIs where the admin permission includes everything in the user one. So Zoom's `chat_message:read:admin` covers all of `chat_message:read`, correct?**

Not according to the listed APIs. Among Zoom's classic OAuth scopes, `chat_message:read:admin` views all users' team chat messages, so it reaches more users than `chat_message:read`, which views the current user's. Its API list is shorter, though. The Zoom plugin's `classic-scopes.md` reference gives it five: Get a message, Get a forwarded message, Retrieve a thread, List user's chat messages, and List a user's chat sessions.

Three APIs listed under `chat_message:read` are missing from the admin scope's list: List reminders, List bookmarks, and List scheduled messages.